`domains.list` and `domains.retrieve` in the Python SDK read a Claude Tag Bundle's domain entries, its host allow and block rules. `list` returns a paginated list, newest first, and iterating over it fetches more pages automatically. `retrieve` returns one entry, given its `apr_` ID and the `bundle_id`. Both are in the beta Claude Tag API, for Claude Enterprise organizations only.

```python
client = anthropic.Anthropic()

domains = client.beta.organization.claude_tag.bundles.domains.list(
    "capp_011CZkZjLP1cWxj5EtMmdgbq"
)
for domain in domains:
    print(domain.id, domain.match.hosts)

domain = client.beta.organization.claude_tag.bundles.domains.retrieve(
    "apr_01Tk7mWb4XcQ9dF2yLs8Vn3e",
    bundle_id="capp_011CZkZjLP1cWxj5EtMmdgbq",
)
```